Hannah trains new staff at a public library and wants to make orientation slides. She has no chat with Claude going on the subject, and she's looking around the interface for a place to begin a fresh presentation.

Claude Slides, the deck-building feature in Claude, has a starting point in the sidebar. Hannah opens **Artifacts** there and starts a deck under **Make something new**. A conversation opens, and she describes the deck in it, for example: "An orientation deck for new circulation desk staff, based on the attached handbook, to be shown on their first morning."

This route is an alternative to the usual one, which is to ask for a deck in any conversation with Claude. The deck opens beside the conversation, where she can edit, present and download it.